The Claude Enterprise Analytics API (`.analytics` under `client.beta.organization` in the SDKs) has two responses whose fields differ on API version `2026-10-21`. Activity summaries arrive in `data`, which takes over from `summaries`. Per-user usage and cost reports identify the person with `actor.email_address`, which takes over from `actor.email`. In both cases the former field is dropped from the response without any error, so code written against the old names has to be updated. Newer SDK and `ant` CLI releases send this version by default.